# Closing checklist for a self-hosted Claude Managed Agents restore

This checklist begins after agents are paused again and sandboxes have started with workspace retention at a temporary `0`. Retention is `CMA_SANDBOX_WORKSPACE_KEEP` on Docker Compose and `dispatcher.retentionDays` on Kubernetes.

## Right after sandboxes start

- Open a session with an agent that isn't paused. Restart your applications once it can run a command.
- Ask the creators of scheduled deployments that you paused to unpause the ones they still want.
- If you use the Files API, run `cma-server files audit` to list files with missing contents.
- Keep the database whose name ends in `_upgraded` while you need what clients wrote after the backup, then drop it.

## After your usual retention limit has passed since the restore

Some older releases add a second condition, which is to wait until you upgrade again.

- Reset the idle time of sessions that you unpaused, since those idle beyond the limit lose `/workspace`.
- Put each noted value into the files of the release running at that time.
- Where you noted none, remove the line from `.env` so the default takes over. On Kubernetes, leave `0`, the default.

## Applying the value

On Docker Compose, this stops running sandboxes. Go to that release's Compose directory in a terminal without `ANTHROPIC_API_KEY`, `ANTHROPIC_AUTH_TOKEN`, `ANTHROPIC_BASE_URL`, or `CMA_SANDBOX_WORKSPACE_KEEP` set. Export `COMPOSE_FILE` if you exported it for the stack, then run:

```bash
docker compose up --build -d
```

On Kubernetes, change to the top directory of that release's archive and run `helm upgrade` for the sandbox chart with the release's values files.